**We changed nothing, everything is on github.com, and today our runner says the server "withheld" git. What did we break?**

Possibly nothing. A Claude Code self-hosted runner that has been working with the Anthropic git proxy (`--use-anthropic-git-proxy`) can start logging `the server withheld Anthropic-managed git for this session` without any change from the operator, because Anthropic decides session by session whether to serve git. First confirm that no repository in the session lives on another host, such as GitHub Enterprise Server, since that alone causes this line. If all of them are on github.com, copy the session ID from the `withheld` line and send it to your Anthropic account team. The reason is recorded on Anthropic's side. Self-hosted environments are in public beta on Team and Enterprise plans.